New Claude Max, Ultra, and Team subscribers can claim their included Claude API credits after 7 days on an eligible plan. The plan also has to be active and in good standing. Subscriptions bought through Claude for iOS or Claude for Android qualify as well; for those, the subscriber claims the credits on claude.ai in a web browser.